During code review for a museum's group-tour planner, a teammate flags this Python line, which is supposed to pick up Claude's request to create a tour booking:

```python
tool_use = response.content[0]
```

The line assumes the request always sits first. On the Claude Messages API, a response with `stop_reason: "tool_use"` holds a `tool_use` content block, the part that names the tool and carries its `id` and `input`. The response might also contain text blocks ahead of that block, in which case index 0 is prose rather than the tool call.

The fix is to scan the content array by type instead of relying on position:

```python
tool_use = next(block for block in response.content if block.type == "tool_use")
```

After this change the planner finds the booking request whether or not any text precedes it, and can read `tool_use.name` and `tool_use.input`.